Falling `thinking_tokens` values over the course of a lengthy exchange are expected on the Claude API. Per-request reasoning tends to shrink as turns accumulate, which matters when the most difficult question comes near the end. The prompt is the place to correct it, and appending `Please think hard before responding.` to that one user message asks for more depth on that turn. This decline is a characteristic of adaptive thinking, under which Claude itself chooses how much to reason on each request.